**If I only pull incremental updates from the MCP Registry, how would I ever find out that a server was deleted? Do I need a periodic full crawl to diff against?**

The incremental feed already tells you. Results fetched from the MCP Registry's `GET /v0.1/servers` endpoint with the `updated_since` query parameter include deleted servers:

```bash
curl "https://registry.modelcontextprotocol.io/v0.1/servers?updated_since=2025-10-23T00:00:00.000Z"
```

A deletion is a status change: the server's `status` field is updated to `"deleted"`. As an aggregator, meaning a downstream consumer holding a local copy of registry data, you should apply those status changes to your copy along with the other updates in the sync. A job that only inserts new servers would keep showing the old status. The MCP Registry is currently in preview, so breaking changes or data resets may occur before general availability.